**Requesting faster Claude Fable 5.2 output through the API**

A developer who calls Claude Fable 5.2 through Anthropic's Messages API and wants output up to 2.5 times faster makes the choice on the request itself. The request needs the `speed` parameter set to the value `"fast"`:

```
speed: "fast"
```

That setting selects Fast mode, which Anthropic describes as the same model with a faster setup and no change in quality.